**Q: Does anything hit the network when I fork a Claude message thread? And can I pick an older reply as the branch point?**

No to both. In the SDK helper for message threads (beta header `message-threads-2026-08-12`), forking sends nothing. The call is `thread.fork()`, spelled `thread.Fork()` in C# and Go, `$thread->fork()` in PHP, and `thread.fork` in Ruby. Traffic starts with the fork's first turn, which uploads the full conversation in a new create request. From then on, the original and the copy are independent of each other.

As for branch points, a fork always takes the whole conversation, never the state at some earlier response. To rewind, start a new thread from `thread.params` with `messages` cut back.